Once a diligence extraction turns up more than roughly 10 issues, a dashboard is offered: severity counts (🔴 / 🟠 / 🟡 / 🟢), counts per house category, and a sortable issue grid with materiality, category and where in the virtual data room (VDR) each item came from. A user can also request it at any time. The output ends with a decision tree for the lawyer, adapted from five defaults (draft the X, escalate, get more facts, watch and wait, something else) to fit what was produced. Both are closing steps of `diligence-issue-extraction` in Anthropic's claude-for-legal corporate-legal plugin.